A newcomer to Claude's Skills feature first needs to understand the architecture and configure the API with the beta headers that Skills require. After that come the first outputs: an Excel spreadsheet, a PowerPoint presentation and a PDF export. The Claude Skills Cookbook gathers these steps in the notebook it designates as the starting point, `notebooks/01_skills_introduction.ipynb`, which is Notebook 1 and carries the title "Introduction to Skills."